**Nine ways to narrow TestDino results**

Automated test results in TestDino can be narrowed by nine common filters. Branch, commit and author are three of them, and environment and browser are two more. Time interval, status, error category and tags complete the set. These filters come from the TestDino docs, and they are listed in `testdino-runs`, the skill for inspecting test runs in the TestDino plugin that is kept in anthropics/claude-plugins-community on GitHub.